A brewery's distributor-ordering agent runs on Claude Platform on AWS, and its stored login for the ordering portal was replaced last week. The developer wants to know who did it and which category of AWS audit record to search.

CloudTrail classifies each IAM action as a Data event (high-volume, data-plane operations) or a Management event (control-plane operations). Vault actions are Management events, and so are webhook actions. Both hold secrets, namely vault credentials and webhook signing secrets, and benefit from default-on audit logging. The replaced vault credential therefore falls under Management events.

The same category includes workspace, external key, telemetry destination, compliance, and rate limit increase request actions, which are organization-scoped control-plane operations. Every other action, including inference and the remaining Claude Managed Agents actions, is a Data event.